**Our plan is an agent on Claude Opus 5.6 with faster output, plus a few one-off calls to the same model. Which platform handles both?**

Claude Models on Google Cloud (Anthropic managed) covers both needs. Fast mode, which runs the same model with higher output tokens per second at premium pricing, is available there for Claude Opus 5.6 in the Messages API and in Managed Agents.

Claude Models on Google Cloud (Google managed) would handle only the one-off calls, since it offers Claude Opus 5.6 fast mode through the Messages API and lists no Managed Agents support. Outside Google Cloud, the Claude API and Microsoft Foundry do not list this model for fast mode. Set `speed: "fast"` on the request for Messages API calls, and on the agent's model object for Managed Agents.